An IT auditor has finished testing user access removal and found one isolated miss among her samples. She is unsure whether one miss forces her to write that the control failed.

The workpaper template of the sox-testing skill, in Anthropic's Finance & Accounting plugin (repository anthropics/knowledge-work-plugins), offers five conclusions:

```
CONCLUSION:
[ ] Effective — Control operated effectively with no exceptions
[ ] Effective with exceptions — Control operated effectively; exceptions are isolated
[ ] Deficiency — Control did not operate effectively
[ ] Significant Deficiency — Deficiency is more than inconsequential
[ ] Material Weakness — Reasonable possibility of material misstatement not prevented/detected
```

Effective is unavailable to her because it requires no exceptions. If she judges that the control operated effectively and the exception is isolated, Effective with exceptions fits. If it did not operate effectively, she chooses among Deficiency, Significant Deficiency and Material Weakness. The skill provides no audit or legal advice, so qualified financial professionals should review the assessment before it goes into audit documentation.